Claude Desktop has been misbehaving for a records clerk named Joel, and he has opened a ticket. The technician writes back asking for technical details from the app. Joel has been sending written descriptions of the problem and doesn't know what else to provide.

What a help desk may ask for is a diagnostic report, which Claude Desktop connected to Claude for Government can produce. Joel makes one from the **Help** menu, under **Troubleshooting**, and exports it to a file.

One step comes before sending it. He should review the exported file before he attaches it to his ticket, so that he knows what he is sharing. The IT help desk is the right contact for this kind of trouble, since it handles questions about the app.